Writing your own driver for Claude's beta browser toolset is easier to follow in one piece, and Anthropic shows it that way for Python and TypeScript. Three browser actions are covered (`navigate`, `screenshot`, `left_click`) along with the state report every driver needs, `_browser_state` or `browserState`. The tool runner executes it with early start turned on, so calls can begin mid-stream. Two parts remain yours: the wrapper called `backend`, built over a browser automation library such as Playwright, and the URL policy, which serves as an illustration. The class is named `MyBrowser`.